**Q: We want a client-side throttle in front of the Claude Tag API. Three services call it, each with its own key. What numbers do we configure?**

Configure two limits, and enforce them across all three services, because every key in an organization shares the same pair of budgets. Each budget permits a burst and then refills steadily:

* **Reads**, meaning every `GET`: a burst of 120, then 2 per second.
* **Changes**, meaning every `POST` and `DELETE`: a burst of 60, then 1 per second.

A separate full-size throttle in each service would overshoot, since the budgets belong to the organization. Your other Admin API calls need no room in this throttle, as their limits are separate. Going over either budget returns `429 Too Many Requests`. The Claude Tag API is a beta that only Claude Enterprise organizations can use.